**Same price, four platforms, no management endpoints**

Pricing and rate limits stay the same when a Messages API request leaves its conversation history on the server. The option is offered in beta on four platforms: Claude in Microsoft Foundry, Claude Models on Google Cloud (Anthropic managed), Claude Platform on AWS, and the Claude API. What is stored can't be enumerated, read back, or removed through any API call. The feature with these properties is message threads, enabled with the `thread` parameter.